**Status line script, macOS, exit code 127 in Claude Desktop's log. Runs fine in my own terminal. Why?**

Code 127 on macOS and Linux means the script ran a command that wasn't found. For a status line script in Claude Desktop on third-party (3P), the fix is to call each tool by its full path instead of by its bare name. Claude Desktop's `PATH` may differ from the one in your terminal, and you can reproduce the app's working directory and `PATH` by running the script from `/` with `PATH=/usr/bin:/bin:/usr/sbin:/sbin`. The code appears in a `sessionStatusLine` entry in `main.log` that says `ended with exit code`, and like every nonzero code it hides the line above the message box. Restart Claude Desktop once the paths are in place.